**Our cheap tier is Claude Haiku 5.5 or Claude Sonnet 5.5, and hard tickets escalate to Claude Opus 5.5. What has been seen when the cheap tier's thinking travels along?**

An observation on 2026-10-14 covered this case for preserved thinking, where earlier `thinking` blocks are replayed in later requests. A block from Claude Sonnet 5.5 or Claude Haiku 5.5 was replayed to Claude Opus 5.5 under two conditions:

- With the history untouched, the result was empty (`[]`), and the block was accepted.
- With the first user message edited, the block was dropped as `prefix_binding_mismatch`.

Claude Opus 5.5 thus applied the prefix check, which tests that the conversation ahead of a block is unchanged, to blocks that other models had produced. Send the history unchanged when you escalate.